**What does shared memory between Claude chat and Claude Cowork look like in practice? A concrete case would help.**

Anthropic offered three examples when it announced the shared memory on August 25, 2026. In one, you tell Claude a single time in chat how your team defines its metrics, and each quarterly business review deck that Cowork builds afterward applies those definitions "with no rebriefing." In another, you ask Cowork to draft an update for your manager, and it already knows who she is and how she likes updates written. The third involves a conference: you brainstorm the agenda in chat, and Cowork knows the headcount, city, and speakers when it builds the budget and logistics document.